When an application built on Claude Platform needs output to arrive faster and the budget can absorb a higher price, the feature to consider is fast mode. Its gain is up to 2.5x in output speed, so that figure is a ceiling. Two conditions apply: the chosen Claude model must be one that supports fast mode, and usage carries premium pricing.